# How to set up entity tracking in the corporate-legal plugin

These steps apply to the Entity Management module (Part 2E) of the cold-start-interview skill in Anthropic's claude-for-legal corporate-legal plugin. The module takes 2–3 minutes and runs only if Entity Management is active.

1. **Upload an org chart or entity list if you have one.** A rough version or a spreadsheet is acceptable. The interview asks for it first because reading a document is faster and more accurate than answering from memory. From the upload it extracts entity names and types (Corp, LLC, Ltd, branch and so on), each jurisdiction of formation, the ownership chain with percentages, and any entities flagged as dormant or inactive.

2. **Without a list, answer the questions.** They cover roughly how many active entities you manage, your key jurisdictions, your registered agent, whether you use an entity management system or a spreadsheet, and your cap table tool. They also ask who owns routine filings (annual reports, foreign qualifications, registered agent renewals), whether subsidiaries have their own governance cadence, and whether intercompany agreements such as services agreements, IP licenses or loans are in place. Your answers become a starter entity table.

3. **Find the result** under `## Entity Management` in the plugin config.

4. **Start the tracker.**

```
/corporate-legal:entity-compliance
```

This command initializes a compliance calendar from the entity list and surfaces annual-report and registered-agent deadlines. It shows which filings are due in the next 30, 60 or 90 days across your subsidiaries.

5. **Revisit the cadence later.** The skill names the entity tracker cadence as one of the settings most often adjusted after first setup, along with the M&A materiality thresholds and the disclosure schedule format and issues memo template.